When the reg-feed-watcher skill (regulatory-legal plugin, Anthropic's claude-for-legal repository) reports an ANPR (Advance Notice of Proposed Rulemaking) or RFI (Request for Information), the digest entry includes this explicit line:

```
Pre-rule. Comment deadline [date]. Route to `/regulatory-legal:policy-diff` only as a pre-positioning analysis (no compliance gap yet).
```

The line primes the policy-diff skill to run its compressed pre-positioning branch. Because a pre-rule notice imposes no requirements yet, a full gap-closure diff is not the analysis wanted.